Returning a metadata URL in the WWW-Authenticate response header is optional under RFC 9728: its Section 5 says a protected resource MAY use the header for that purpose. This optional wording showed that the Model Context Protocol could stop demanding the header from every server and still comply with the RFC. MCP proposal SEP-985, created 2025-07-16, quoted the sentence as its evidence. Since SEP-985 now stands as a Final record of the accepted design, implementers should check the current MCP specification for what applies today.